Should a gym chain's membership bot hand-write its loop? The team has two bots on the Claude API. The first only trims bulky class-schedule results and catches failures from a booking tool. The second pauses memberships, and a manager must approve each pause.

The first bot belongs on the SDK tool runner (beta), which calls the API, executes tool functions, feeds results back and repeats until Claude stops calling tools. Error interception and result modification don't require a manual loop: the runner lets code inspect a result before it returns to Claude, through `generate_tool_call_response()` or `generateToolResponse()`, and change it before it goes back.

The second bot fits the manual agentic loop, which is the recommended choice for human-in-the-loop approval, custom logging or conditional execution. A team that keeps approval on the runner anyway can gate inside the tool's run function and return a "user declined" result.